**It's our bucket, so I assumed I could open the stored safety data and read the conversations. Why can't I?**

Owning the bucket doesn't make that data readable. Enterprise Frontier Safeguards (EFS, in beta) writes Sealed Safety Data to your storage: prompts, responses and model reasoning, all encrypted in Anthropic's format. Your team can't read Sealed Safety Data, even when it's in a bucket in your own cloud account. What you're looking for is a Transcript, a readable copy of a prompt and response made for your team. Anthropic sends Transcripts to a workspace's Case bucket, which you pick under **Safety Case and Transcript storage** in the Claude Console.